An accounting-software developer switches his invoice-matching agent's container from root to an ordinary user account. From then on, jobs that rely on saved vendor notes fail, and two lines appear in the log: `cannot create the memory store's folder` and `the worker host must make this mount path writable`.

The agent is built on Claude Managed Agents (beta) in a self-hosted environment. The SDK's `EnvironmentWorker` (Python, TypeScript or Go) places each attached memory store in a folder under `/mnt/memory`. Those two messages mean that the user running the worker lacks permission to create directories there.

He fixes it by creating the parent path and giving ownership to the worker's account:

```bash
mkdir -p /mnt/memory && chown <worker-user> /mnt/memory
```

`<worker-user>` stands for the account that the worker process runs as. A session left `idle` by the failed mount then needs a `user.interrupt` event to re-queue its work.